In two or three years, the idea that people will still pick up their phone and wonder what is happening with their money "seems unrealistic," Aaron Dignan said in Anthropic's Q&A. His planning assumption is a 10-20% improvement in models over the next couple of years, and it does not depend on AGI or artificial superintelligence (ASI) arriving. Dignan, VP of Product & AI at Rocket Money, described this as how the company behind the Rowan assistant plans beyond the models currently available.